A profile has to exist before it can be adjusted, so the privacy-legal plugin in Anthropic's claude-for-legal repository checks for one first. Claude is told to read `~/.claude/plugins/config/claude-for-legal/privacy-legal/CLAUDE.md` along with the shared `~/.claude/plugins/config/claude-for-legal/company-profile.md` in the directory above. Two conditions mean setup has not been done: the plugin config does not exist, or it still contains `[PLACEHOLDER]` values. In either case Claude is to send the user to `/privacy-legal:cold-start-interview`. This check is the opening step of the `/privacy-legal:customize` skill.